**Q: Someone told me Juno puts the cost of getting a chronic illness diagnosed in the U.S. at around $30,000. Did I hear that correctly?**

You did. By Juno's own figures, getting a chronic illness diagnosis in the U.S. is often slow and expensive, on the order of $30,000 per patient. The number is the company's own and appears in Anthropic's customer case study on Juno, an AI health assistant for people with chronic illness whose voice and text agents run on Claude. It is an approximate figure, stated for the U.S. Juno treats diagnosis as its larger goal and wants to compress the process by structuring a patient's history, lab results and daily conversation into a page a doctor can read.